A landscaper's prospect list includes three property managers with phone numbers and nothing else. He still wants to reach them and asks what he can do, given that an email has nowhere to go.

The outreach-composer skill, part of Anthropic's Small Business plugin, has Claude decline to draft email for such contacts and offer two routes. Its gotchas file gives this example reply:

```
3 of these have a phone number and no email. I'm not drafting email for
them. Two options:

  · A call script — same opener, same reason for reaching out, built to say
  · Send them back to lead-finder to look for an address first

Which?
```

With the call script, the landscaper keeps the opener and the reason for contact, written to be spoken. The other route returns those contacts to lead-finder to search for an address first. He picks, and Claude guesses no address either way.